An index error started showing up in the logs of a pet-sitting marketplace's message drafter. The Python code fetched `response.content[1]`, on the theory that Claude Sonnet 4.6 always puts reasoning first and the reply second. The theory dated from extended thinking, where a fixed budget came with thinking at the start of each assistant turn.

The drafter now sends `thinking={"type": "adaptive"}`. With adaptive thinking on the Claude API, Claude Sonnet 4.6 thinks only when the request calls for it, so some responses have no thinking block. Parsing has to go by block type instead of position:

```python
for block in response.content:
    if block.type == "text":
        print(block.text)
```

This loop picks out the reply whether or not thinking came before it. Any other code in the app that expects a thinking block in every response needs the same change.